**Spend limits under Linked billing**

Linked billing is the beta Claude Platform OAuth feature that charges your app's Claude API requests to a customer's Claude organization. Two customer-side limits apply to those requests: the spend cap that the customer set for your app, and the monthly spend limit of the customer's organization. The spend limits that you set for your own organization and its workspaces don't apply to them.